**An upgrade that works for one agent and fails for another**

Two Claude Managed Agents (beta) agents receive an identical model update. The first accepts it, and the second answers with a 400 error. One possible difference is that the second agent consults another model for advice, and that model can't be combined with the new one. Resend the request with both changes in it, so that the agent's new model and the consulted model form a valid pair once the update applies. The consulted model is called the agent's advisor.